Three contractors are splitting one job for a podcast-and-radio advertising platform: an independent checker for the record Anthropic keeps of access events. The lead developer wants each ticket to link to the published rules for that piece.

The record is the Access Transparency transparency log, in beta and available to eligible customers through the Compliance API. Its standards divide along the same lines as the tickets:

| Ticket | Standard |
|---|---|
| Canonical JSON for leaves (each event's log entry) | RFC 8785 |
| Merkle tree, inclusion proofs, consistency proofs | RFC 9162 |
| Tile, entry bundle, and checkpoint formats | C2SP tlog-tiles and C2SP signed note |

The RFCs are at https://www.rfc-editor.org/rfc/rfc8785 and https://www.rfc-editor.org/rfc/rfc9162, and the C2SP specifications at https://c2sp.org/tlog-tiles and https://c2sp.org/signed-note. The lead should allow for rework, since endpoints and response shapes can change during the beta. Anthropic's open-source verifier, `axt-verify`, is the ready-made alternative.